**Q: Since I sent the schema in as `output_format`, I guessed the result would come back under that same name. Is that right?**

The names differ. In the Anthropic Python SDK, `output_format` is the argument going in, and `parsed_output` is the attribute coming out. When you use structured outputs (Claude's response follows a JSON schema you supply) through `client.messages.parse`, the returned object carries the structured result on `parsed_output`:

```python
from pydantic import BaseModel

client = Anthropic()


class Payload(BaseModel):
    message: str


response = client.messages.parse(
    model="claude-opus-5-6",
    max_tokens=1024,
    output_format=Payload,
    messages=[{"role": "user", "content": "Write a message about an invalid email."}],
)

print(response.parsed_output)
```

Here `Payload` describes the shape that `claude-opus-5-6` should follow, and the last line prints the result.